# Annotated record: one Compliance API activity, field by field

```json
{
  "id": "activity_01DeFgHjKmNpQrStUvWxYzAb",
  "created_at": "2026-04-10T08:09:10Z",
  "organization_id": "org_01Wv6QeBcDfGhJkLmNpQrSt8",
  "organization_uuid": "abcdef01-2345-6789-abcd-ef0123456789",
  "actor": {
    "type": "user_actor",
    "email_address": "user@example.com",
    "user_id": "user_01TuVwXyZaBcDeFgH2JkLmN4",
    "ip_address": "192.0.2.34",
    "user_agent": "Mozilla/5.0..."
  },
  "type": "claude_chat_created",
  "claude_chat_id": "claude_chat_01CdEfGhJkMnPqRsTuVwXyZa",
  "claude_project_id": "claude_proj_01KGp4eZNug9ri4kE35RSppq"
}
```

**The first six keys** appear on every entry in the Compliance API Activity Feed; `created_at` is an RFC 3339 string. The two organization fields may be `null` for events not tied to an organization, such as activities that belong to an account, and on a copied activity they name the organization that received the copy.

**`actor.type`** is the discriminator of a union and decides which other actor fields exist. Besides `user_actor`, the values are `api_actor`, `admin_api_key_actor`, `unauthenticated_user_actor`, `anthropic_actor`, `system_actor`, and `scim_directory_sync_actor`. A handler should pass unknown values through and ignore unexpected fields.

**`user_actor`** marks a signed-in claude.ai or Claude Console user, but processes that Anthropic runs on a user's behalf can carry it too, instead of `system_actor`. It is not proof that the person acted.

**`type`** determines the remaining fields: `claude_chat_id` here, `claude_file_id` on file events. Had this been `claude_chat_viewed`, it would mean only that a Claude app loaded the chat from Anthropic's servers. Such loads are not deduplicated, can happen in the background, and are skipped when an app shows a cached copy, so their counts vary across web, desktop, and mobile.

**What a file event lacks** is a name. As of September 24, 2026, `filename` and `title` on activities about files, project documents, and artifacts are always `null`, an empty string, or omitted, including on activities recorded before that date.